Understanding how raw data becomes the analytical tables behind a dashboard can be broken into five ordered tasks. An explorer begins at the output tables, follows them upstream, and sorts out which layers are raw, staging and mart. The transformation chain from raw data to analytical tables is then mapped, and lastly the points of enrichment, filtering or aggregation are recorded. That sequence, intended for unfamiliar data environments, is the lineage and dependencies guidance of `/explore-data` in Anthropic's Data Analyst plugin.